**`anthropic_skill` is stricter about roles than memory resources**

`anthropic_skill` demands at least a developer role from a login, and that applies to reads as well as changes. `anthropic_beta_memory_store` and `anthropic_beta_memory` are the opposite case in the Anthropic Terraform provider: on the Claude API, a login can work with them without any developer role. Switching to a personal key scoped to a workspace doesn't remove role limits. Your role restricts that key too, and skills and reading environments are among the things it restricts.